The `/port-task-data` command in Claude Code picks up a Claude Cowork task with its context. First open the task in Cowork and select "Download task data." Unzip the download, open the folder in Claude Code, and run:

```
/port-task-data
```

A separate option, "Export your Cowork data," sits on the card on the desktop home and is for keeping a copy of everything.